A customer-held bucket and key is one arrangement under Enterprise Frontier Safeguards (EFS) for customer traffic (beta), in which the customer's safety data goes to storage the customer holds. That customer must be eligible for EFS. The requirement stands for promptable offerings, where end users send open-ended prompts and get open-ended output, and equally for non-promptable ones. The company serving Claude takes the customer through onboarding as far as Anthropic's approval, and after that sets up the customer's bucket and key.